Every minute, a cron job at a gardening-advice service lists the stores where its agents keep what they remember, only to spot new or removed ones. Claude Managed Agents webhooks (beta, header `managed-agents-2026-04-01`, on the Claude API and Claude Platform on AWS) can replace that polling with three memory store events.

`memory_store.created` fires when you create a store, and also when an Anthropic-operated process clones one of your existing stores, so the handler may see stores that the service never made itself. `memory_store.archived` fires on archival, but archiving an already-archived store emits nothing. `memory_store.deleted` fires on deletion, including deletion of a store that was already archived.

The coverage stops at the store level. Individual memories and memory versions emit no webhook events, so a subscription won't report that one note about a customer's tomato beds was added or edited.